**Q: I manage a team that updates a shared tracker in Claude all week. On Friday I'd love a recap without reading every line. Possible?**

Yes. You can always go back to a shared artifact later and ask Claude about it. An artifact is an item such as a doc or tracker that Claude created from a chat. Open the tracker and ask something like "What did the team get done this week?" and Claude gives you a summary.

To find the tracker again, use the artifacts tab, which holds the artifacts you've made along with those shared with you. Your Claude plan determines what you can make and share.